# Design Note: Who Controls Design Systems in Claude Design

A design system holds an organization's brand colors, typography and component patterns. Claude Design, the Claude feature for making designs and prototypes through chat, uses it when building. This note explains how a design system gets into Claude and who can distribute it.

**Plan coverage.** Claude Design is on by default on Free, Pro, Max, Ultra, Team and Enterprise plans. Design systems have narrower coverage, because the Free plan doesn't include them in Claude.

**Importing.** The `/design-sync` command in Claude Code pulls a design system in, so that new work begins from components that already exist. One or several systems can come from a GitHub repo, design files, raw uploads or a local codebase. Claude works with those real components, checks what it produces against the system, and makes corrections before showing the result.

**Migrating.** The standalone version of Claude Design closed on December 14, 2026. Users on paid plans can move design systems they made there from the Artifacts page in Claude, after which the systems are usable in any chat and in Claude Code. Under the HIPAA-ready configuration, the move happens only when an Owner or Primary Owner uses "Move everything." Free users can download design systems they own.

**Distributing.** On Team and Enterprise plans, two actions belong only to an Owner or Primary Owner: sharing a design system with everyone in the organization and setting the default.

**Effect on everyday users.** After the organization's design system is set up, each new project inherits it. Colors, fonts and components are present from the start, with no asset uploads or configuration.